**Q: How does the "phone a friend" prompt for Claude work? Does it email people for me?**

It doesn't contact anyone; you do the outreach. The prompt, from Claude Academy's discernment toolkit, helps you find people in your network who can judge a piece of work before you rely on it. Claude goes one step at a time and waits for your answer:

1. Check whether your email is connected, and give connection instructions if not.
2. Ask for the work as an upload, pasted text or link.
3. State the topic and the expertise needed to judge it.
4. Search your email for people with that expertise.
5. Suggest 2–4 reviewers, each with a one-line reason and a short message you could send.

Claude is also told not to guess at names and not to quote your emails in the suggested notes.